Two interns at an aquarium-supplies shop are setting up Terraform for a product-advice bot on Claude Models on Google Cloud (Anthropic managed). One wants the first run to create the very workspace that the provider block points to. The other assumes that naming a workspace keeps their credentials out of all others.

Both ideas need correcting. On this platform, and equally on Claude Platform on AWS, the Anthropic Terraform provider block takes `workspace_id` where a Claude API setup requires `organization_id`. The value names the workspace that the provider acts in, and that workspace must already exist when `terraform plan` runs, so it has to be created beforehand.

The argument is also no access control. What the cloud credentials can reach is determined by the cloud's IAM, so any limits on the interns' access belong there.